**Q: What does "Part 0" cover in the legal-clinic cold-start interview?**

Part 0 is the opening stage of the professor interview in the cold-start-interview skill, part of the legal-clinic plugin in Anthropic's claude-for-legal repository. The skill tells Claude to begin there and take three items in order. First comes a role check, to confirm that the user is the supervising attorney. Ethical preconditions come second. Integration availability comes third, covering Clio and document storage. If the role check shows that the user isn't the supervising attorney, Claude is told to stop and redirect instead of continuing the interview.